A second-year student asks her clinic's AI tool for a custody motion and gets questions back instead of a document. Nothing is broken. Her professor set the pedagogy dial in Anthropic's legal-clinic plugin, the setting for how much the skills do, to Teach.

In the Teach setting, the skill does not produce work product. Students draft, and the skill asks Socratic questions and gives feedback. It shows a model only after two attempts, so she needs to write the motion herself, take the feedback and try again before a model appears. The plugin's cold-start interview describes Teach as the slowest and most pedagogical of the three options (the others are Guide and Assist) and as good for clinics where learning is the primary goal.